A warranty-claims agent for an appliance maker fetches a purchase record, gets back an entry for the wrong model of dishwasher, and carries on drafting an approval. The developer wants it to pause and judge what each lookup returned.

Reflecting after tool use is one of the two places where Claude's thinking helps most, along with complex multistep reasoning. A prompt can steer that thinking before the response and also between tool calls, which is called interleaved thinking. On Claude 4.6 and later models or Claude Mythos Preview, use `thinking: {type: "adaptive"}` and add:

```text
After receiving tool results, carefully reflect on their quality and determine optimal
next steps before proceeding. Use your thinking to plan and iterate based on this new
information, and then take the best next action.
```

The instruction asks Claude to weigh the mismatched record and plan again before choosing its next action.